The binder-gauntlet skill in Anthropic's anthropics/life-sciences repository makes independence its first principle: a check on a designed binder only adds evidence if the design loop did not optimise against it. Predictors, seeds and physics terms outside the design objective are therefore preferred. One trade-off follows, because a predictor used for selection joins the objective. The skill says to state the A4 consensus rule before the first round, hold at least one predictor or protocol back for the final pass, and record in topic 1 of the validation dossier which checks steered selection and which stayed independent.